A developer who wants to reach remote Model Context Protocol (MCP) servers from either the Messages API or Claude Managed Agents can do so on the Claude API, on Claude Platform on AWS, or on Claude Models on Google Cloud (Anthropic managed). All models are covered by both APIs there. The choice of model does not change the release stage, since every model has the capability in beta. The feature that provides it is the MCP connector.